A logistics team runs a shipment-tracking assistant in Kubernetes and moved its identity tokens over to Idira Secure Workload Access (SWA), the SPIFFE implementation in Idira's Secrets Manager. They kept pointing at the cluster's own issuer address, and calls to the Claude API now fail with a `401`. The **Authentication events** tab in the Claude Console shows `jwt_kid_not_in_jwks`.

The pod's token is a JWT-SVID, a short-lived JWT that SWA issues, and Workload Identity Federation exchanges it for an Anthropic access token. Because SWA is the issuer, the first check is the federation issuer behind the rule: it should carry the SWA issuer URL, not the URL of the Kubernetes cluster. If the URL turns out to be correct already, the next thing to investigate is key rotation and caching.